Emma Teng, Braintrust's Head of AI and Data, described in Anthropic's case study how AI tools improve recruiter efficiency on the recruiting platform. "Recruiters would love to speak to more candidates, but it's time-consuming," she said. "With AI conducting the interviews, you can spread your net a little wider. This is a win-win for recruiters and talent."